**A teammate's session died at clone with "GitHub authentication required." I run the runners. Is this mine to fix?**

It's your teammate's to fix. On a Claude Code self-hosted runner using the Anthropic git proxy (`--use-anthropic-git-proxy`), Anthropic relies on the GitHub OAuth token stored for whoever created a user session. When that creator has no working GitHub connection on claude.ai, the clone fails and the git error contains this text:

```
GitHub authentication required. Please reconnect your GitHub account.
```

Ask the person who created the session to open their claude.ai settings and connect GitHub, or reconnect it if they had linked it earlier. Self-hosted environments are in public beta on Team and Enterprise plans.